**Q: How do I tell an MCP client which dimensions my icon works at? And what happens if I skip that?**

Use the optional `sizes` property. In the Model Context Protocol proposal SEP-973 (created 2025-07-15), it is a string naming one or more sizes at which the icon file can be used. Examples are "48x48" for a single size, "48x48 96x96" for two, and "any" for scalable formats like SVG. A TypeScript example with a placeholder URL:

```typescript
const icon: Icon = {
  src: "https://example.com/icon.png",
  sizes: "48x48 96x96",
};
```

If `sizes` is left out, the client should assume that the icon can be used at any size. This describes the design as accepted in SEP-973, and the current MCP specification is the authority on present requirements.